The no-copies rule for Claude connector downloads (experimental `io.modelcontextprotocol/files` extension) keeps link details inside the download target. Elsewhere in the tool's result, don't repeat the URL, its query string or a long value from it, a token from its path, or a header's value. Add no other signed link to your storage either. A copy can cause Claude to leave the file out or to replace the result with an error.